**Does an MCP tunnel take care of security for my internal servers?**

*New to this. We're on Claude Enterprise, and I figured that once an MCP server sits behind a tunnel there's nothing left to think about. True?*

No, a tunnel doesn't cover everything. The Security model reference page for MCP tunnels in Claude Enterprise explains both sides: what a tunnel protects and what remains. Read it at https://platform.claude.com/docs/en/agents-and-tools/mcp-tunnels/claude-enterprise/security.

Here is one concrete reason to do so. A route, which maps a name to an internal server's URL, exposes every path on that host and port to Claude and to any process able to reach the tunnel stack's proxy. The routing rules also say to route only to MCP servers that require OAuth and, if sign-in needs it, to their authorization server.